The `anthropic_beta_external_storage` data source in the Anthropic Terraform provider, which represents a bucket in an organization's own cloud account, has eight read-only attributes:

```
created_at
display_name
id
provider_config
setup_template_version
status
updated_at
user_profile_id
```

The `display_name` attribute is a human-friendly name and is null if none was set. The `user_profile_id` attribute gives the user profile the storage is bound to, or null.